Raw media capture and injection are listed for two Zoom Video SDK platforms, and each of them is a C++ SDK. Someone writing a headless bot is pointed to the Linux SDK, whose API reference is `linux/references/linux-reference.md`. Someone writing a desktop application is pointed to the Windows SDK, with `windows/references/windows-reference.md` as its API reference. The Zoom plugin in the anthropics/knowledge-work-plugins repository makes this distinction in its skill named `build-zoom-video-sdk-app`.